**Moving a seat-based Claude Enterprise plan early or at renewal**

An organization with Standard and Premium seats has two possible timings for leaving its legacy seat-based Claude Enterprise plan. It can wait for the next contract renewal, when the transition takes place, or it can ask to go sooner through its Anthropic Contact or the Sales team. Checking spend limits first matters, as a low one can block users quickly after the change. Either timing leads to the usage-based single Enterprise seat model.